**Who can tag projects through the API**

Two conditions decide whether a Claude project can be tagged over the API. First, the organization must be an eligible Claude Enterprise organization, because tagging through the API is still in beta and limited to those organizations. Second, the project itself must be able to have tags, which isn't true of every project. Both conditions apply to Update Project Tags, the method in Claude's Admin API for project tags that sets or removes a project's tag values.